**New to the Claude API here. I keep describing the style I want in words, but I'd like more consistent replies. Is there a name for just showing Claude what good output looks like?**

That technique is called few-shot or multishot prompting: you place sample outputs in the prompt itself. It ranks among the most reliable ways to steer three things in Claude's responses: format, tone, and structure. A large collection isn't needed, since a few well-crafted examples improve both accuracy and consistency.

Start with 3–5 examples that resemble your real use case and differ from each other, and wrap them in `<example>` tags so Claude can tell them apart from your instructions. This advice covers current Claude models, including Claude 4.6 and later models and Claude Haiku 4.5.